**Checking a telemetry destination's last error in Ruby**

To see the last error or last success of a telemetry destination, read `last_error`, `last_error_at` and `last_success_at` under `delivery_health.traces`, no longer directly under `delivery_health`. After a delete, the response identifies the destination with `telemetry_destination_id` rather than `id`. These changes came on 2026-12-16 with Anthropic Ruby SDK 2.22.0, which added telemetry destinations outside beta and removed deprecated fields from the beta resource. Since that release the beta resource matches the generally available API's fields and sends no beta value by default.